**Just installed the `ant` CLI and want to experiment from my desktop. Do I have to paste a secret key into a config file first?**

No. Anthropic recommends choosing a Claude API authentication method by where the code runs, and for code on your own computer the recommended method is signing in with the CLI:

```bash
ant auth login
```

The sign-in also helps if you plan to send direct HTTP requests yourself, because you can obtain an access token this way and send it in the `Authorization` header as `Bearer <token>`. This advice is tied to location. Code in CI or on a server with an identity provider should use Workload Identity Federation, and code running anywhere else has other options, including a Developer API key.